**A limit message in the middle of a big job**

Hannah writes technical manuals and asked Claude Code to check a hundred chapters in parallel, one helper per chapter. Partway through, this appears, and she assumes she has to restart:

```text
Concurrent subagent limit reached
```

No restart is needed. A subagent is an assistant that Claude delegates a task to, and Claude Code caps how many of them Claude can run at once in a session. The message means that cap is currently reached. Once running subagents finish, Claude can start more, so the remaining chapters can be picked up as earlier checks complete. From v2.1.349 the default cap is 64 on a machine with more than 4 GB of memory and 32 with 4 GB or less. Hannah can change it by setting `CLAUDE_CODE_MAX_CONCURRENT_SUBAGENTS` to a positive whole number.